Endpoint verification is a mandatory step in webhook mode of SEP-3415, the Model Context Protocol (MCP) Events extension created 2026-10-05. It must succeed before delivery to a callback URL is activated. Its target is reflection and amplification DDoS, in which an attacker subscribes a victim's URL. The result is cached per `(principal, url)`, meaning per pair of authenticated caller and callback URL, and it is combined with subscribe rate limits and per-destination rate limits.